Webhook delivery doesn't exist on a self-hosted Claude Managed Agents server: the server sends no webhooks, so handlers written for the hosted service's webhook notifications never fire. Two mechanisms cover the gap. Applications follow their sessions on the event stream, which the self-hosted server shares in format with the hosted service. Workers get their tasks by polling for work.